Priya, a backend developer, gets a chat message from a teammate with the address of a git repository that holds a useful add-on for Claude Code. She is in the middle of a terminal session and wants to try it now.

Claude Code 2.1.337 added a direct route: `/plugin install <git address>` in the terminal. Priya types or pastes the address after the command, the plugin is installed, and she can use it right away. Three address forms are accepted: one beginning with `git@`, one beginning with `https://`, and the short `owner/repo` form.

```
/plugin install owner/repo
```

Here `owner/repo` stands for the repository's actual owner and name. If her teammate had sent a `git@` or `https://` address instead, Priya would paste that in the same place.